An operations engineer starts a whole test stack with one script, and the MCP server process quits immediately whenever the login service comes up a few seconds late. She suspects a broken install.

This is expected of the TypeScript and Python example servers in MCP's authorization tutorial for protocol version 2026-07-28. Both fetch the authorization server metadata at startup, so they exit if the authorization server can't be reached. The TypeScript example also throws when the request fails or when the metadata's `issuer` differs from the configured `ISSUER`:

```typescript
const metadataResponse = await fetch(METADATA_URL);
if (!metadataResponse.ok) {
  throw new Error(`Metadata request failed: ${metadataResponse.status}`);
}
const oauthMetadata = (await metadataResponse.json()) as OAuthMetadata;
if (oauthMetadata.issuer !== ISSUER) {
  throw new Error(`Unexpected issuer: ${oauthMetadata.issuer}`);
}
```

She should have the authorization server reachable before launching the MCP server, and read the error to tell a failed request from a mismatched issuer.